Who says yes when a public library's agent, busy merging duplicate catalogue records, stops and waits for permission? During opening hours a librarian can answer; the weekend batch has no one at the desk.

Claude Managed Agents leaves that decision to the client. A paused tool call, one whose `evaluatedPermission` is `'ask'`, is resolved by sending a tool confirmation event to the session. With PHP SDK 1.0.0+ the pattern is:

```php
use Anthropic\Beta\Sessions\Events\ManagedAgentsUserToolConfirmationEventParams;

// $event is the paused tool-use event
$client->beta->sessions->events->send(
    $session->id,
    events: [
        ManagedAgentsUserToolConfirmationEventParams::with(
            result: approve($event) ? 'allow' : 'deny',
            toolUseID: $event->id,
        ),
    ],
);
```

`approve()` is the developer's own function, not part of the SDK. It can ask a person or apply a house rule. For the library, it prompts the librarian on weekdays and returns false for the weekend batch, because unattended runs should answer `deny`. Answering `allow` to every paused call is never the right shortcut.